**What belongs in `{organization_id}`?**

*Security posture path in the Compliance API has an `{organization_id}` slot. Where do I get that value?*

Get it from the List organizations call. The slot in `/v1/compliance/organizations/{organization_id}/security_posture` takes the `uuid` of a linked organization as List organizations returns it, a value shaped like `91012d09-e48b-438e-a489-1bebfd8fa6f9`. Any other value returns 404.

A sound pattern is to call List organizations first, read the `uuid` of the organization that you want, and put that into the path rather than typing an identifier by hand. The key matters as well: a Compliance Access Key for the parent organization can name any linked organization, while a key for a single organization can name only its own.